**`--catalog` and `--config` in the MCP Inspector TUI**

These two flags tell the MCP Inspector's terminal interface (the TUI) which file to read servers from. `--catalog` opens a writable catalog and seeds it empty if the file is missing. `--config` starts a read-only session and errors if the file is absent.

```bash
mcp-inspector --tui --catalog mcp.json
mcp-inspector --tui --config mcp.json
```

Given neither flag and no ad-hoc target (a server specified on the command line), the TUI uses the default writable catalog `~/.mcp-inspector/mcp.json`.